Kwame inherited an inventory dashboard that renders in Claude as an MCP App, an interactive UI attached to an MCP server. Warehouse staff asked for a way to save stock counts to their computers, and nobody has updated the project's dependencies in a long time. He wants to know whether he can build the export on what is installed.

The answer depends on one version number. MCP Apps save files to a user's device with `app.downloadFile`, and that method requires `@modelcontextprotocol/ext-apps` 1.1.2 or later. Kwame checks which version of the package the project uses and upgrades if it is older than 1.1.2. The right version doesn't guarantee downloads everywhere, because Claude doesn't offer them in every place the app's UI can appear. His script also reads `app.getHostCapabilities()?.downloadFile` after `app.connect()` resolves, and it shows the export control only when that value is set.